**Isn't `pg_dump -Fc` output already unreadable? Why pipe it through `age`?**

*I assumed the dump of our self-hosted Claude Managed Agents database was safe to keep as it is.*

That assumption is wrong. A dump of this database holds all session history in plain text, which is why the pre-upgrade backup encrypts it. The `pg_dump -Fc` output goes straight into the `age` encryption tool (version 1.4.0 or later), which uses your public backup key, `cma-backup.agepub`. The end of the pipeline is identical on Kubernetes and Docker Compose:

```bash
age -r "$(cat cma-backup.agepub)" -o cma_server-<old-version>.dump.age
```

Here `<old-version>` is the old release's number. Both procedures run `set -o pipefail` before the pipeline, and any error means that the backup isn't usable.